**20,000 tokens: the lowest loop allowance the Claude API will take**

Twenty thousand tokens is the smallest allowance that can be offered for a whole agentic loop. An application that derives the number from past usage can land below that line for short tasks, and the request then fails with a 400 error. Switching from Claude Opus 5.6 to Claude Haiku 5.5 changes nothing, since every supported model shares the floor. The setting in question is `task_budget.total`, part of the task budgets beta (header `task-budgets-2026-03-13`), written `taskBudget.total` in Java and PHP and `TaskBudget.Total` in C# and Go.